`anthropics/skills` is the GitHub repository that holds the open-source `claude-api` skill, an Agent Skill that gives Claude reference material for the Messages API and Claude Managed Agents (beta). One `npx` command installs it from there, with `--skill claude-api` selecting this skill:

```bash
npx skills add https://github.com/anthropics/skills --skill claude-api
```